**Q: Could someone show me the Python for attaching the Linear MCP server to an existing Managed Agents session?**

With the Python SDK and Claude Managed Agents (beta, header `managed-agents-2026-04-01`), call `client.beta.sessions.update` on a `session` that you already created:

```python
client.beta.sessions.update(
    session.id,
    agent={
        "tools": [
            {"type": "agent_toolset_20260401"},
            {"type": "mcp_toolset", "mcp_server_name": "linear"},
        ],
        "mcp_servers": [
            {"type": "url", "name": "linear", "url": "https://mcp.linear.app/sse"}
        ],
    },
)
```

The `mcp_servers` entry defines the server and names it `linear`. The `mcp_toolset` entry refers to that server through `mcp_server_name`, which carries the same value as the server's `name`. Both arrays replace the session's existing ones, so list everything that you want to retain, such as `agent_toolset_20260401` here. The session must be `idle` with no open workflow run.